`kms:Decrypt` on the bucket's key is one of the permissions a person needs to read an Amazon S3 Case bucket in Enterprise Frontier Safeguards (beta), along with `s3:GetObject` on the prefix and `s3:ListBucket` on the bucket. Restrict the listing with an `s3:prefix` condition, since the rest of `transcripts/` can hold requests that don't lead to a Safety Case (an investigation request). Anthropic recommends this per-prefix split so alert triagers don't see prompts and responses. Writing responses additionally takes `s3:PutObject` on `review-responses/*` and `kms:GenerateDataKey` on the key.